A backend contractor is writing a small client library for a retailer. He already has a function that fetches details about one of the retailer's Claude credentials, and now he needs one that changes a credential. He is searching for a separate address to send the change to.

There is no separate path. In the Claude API's beta organization API, Update API Key uses the same path as Retrieve API Key, and the HTTP method tells them apart:

```
GET  /v1/organizations/api_keys/{api_key_id}   Retrieve API Key
POST /v1/organizations/api_keys/{api_key_id}   Update API Key
```

His update function can build the URL exactly as the fetch function does, substituting the key's ID for `{api_key_id}`, and send a POST. The Enable, Disable and Revoke endpoints are also POST requests, but each adds a suffix (`/enable`, `/disable`, `/revoke`); Update API Key has none.